**Making a portability table for our team: which platforms have Claude web search, and which version on each?**

The web search tool is stable on five platforms:

- Claude API
- Claude Platform on AWS
- Claude Models on Google Cloud (Anthropic managed)
- Claude Models on Google Cloud (Google managed)
- Microsoft Foundry

Two rows need a footnote. The Google-managed offering and Microsoft Foundry are listed with only the basic tool, `web_search_20250305`.

Add a column for dynamic filtering, the feature of `web_search_20260209` and later in which Claude filters results with code. It is available on the Claude API, Claude Platform on AWS, Anthropic-managed Google Cloud, and Microsoft Foundry deployments hosted on Anthropic. For Foundry, then, record who hosts the deployment, since those hosted on Anthropic are the ones with dynamic filtering.